Marisol, a freelance illustrator, has just been hired by a design studio on a Claude Team plan. She has a year of chats and projects in the Claude account she opened herself, on the same email address the studio invited, and she wants to carry on with them inside the studio's workspace.

Claude's voluntary migration, supported on Team and Enterprise plans, handles this. She selects "Use your organization only," which shows two options, and picks "Bring what you can." That option sends whatever is eligible to move into the organization's workspace. The decisive step is the "Move now" button: after she clicks it, the move can't be reversed. Her personal account closes and will be deleted, together with anything that stayed behind, under Anthropic's data retention practices. Marisol saves the content that can't move, such as custom skills, before she clicks.